A developer on a fleet-dispatch tool logs in with `gcloud auth application-default login` under a different account, yet her requests to Claude Models on Google Cloud (Anthropic managed) still run as the old identity. A shared helper module builds the client, and she hasn't read it.

The SDK client for this offering, the Claude API run by Anthropic behind a Google Cloud project, checks for credentials in a fixed order and uses the first one it finds:

1. A token provider passed when the client is created, meaning a function or token source that returns an access token (`token_provider` in Python).
2. A Google credentials object passed when the client is created (`credentials` in Python; the Go SDK lacks this option).
3. Application Default Credentials (ADC).

Her login changes only the third. If the helper passes either argument, it wins, and removing it lets ADC apply.